**Does `claude --cloud` always spin up a new session? I want to send another message to one I already have.**

No, the Claude Code `--cloud` flag does one of two things depending on what you pass it. Give it a task description and it creates a new cloud session:

```bash
claude --cloud "Fix the login bug"
```

To reach an existing session, pass `--cloud` an identifier for that session and use it together with `-p`. Claude Code then queues your message into that session instead of creating another one. The identifier can be a session ID, which looks like `session_...` or `cse_...`, or it can be a claude.ai/code URL.